**Cost breakdown by team. Claude Console org, not Enterprise. Project tags?**

Not in your case. Project tags, the beta labels that classify usage and cost on claude.ai projects by codes such as a cost center, are for Claude Enterprise organizations. A Claude Console organization has a different route: break down cost by workspace with the Usage and Cost Analytics API. The type of organization decides the method. Claude Enterprise groups spend by the tag values set on its claude.ai projects, while Claude Console splits it by workspace, so the Usage and Cost Analytics API is where to look.